**What is Claude Frontier Academy?**

Claude Frontier Academy is an Anthropic training program to which organizations nominate their strongest people so that they can build deep, hands-on skills with Claude. The organization chooses who to put forward. Anthropic frames the need this way: organizations are putting AI to work to speed up how they operate and to create new products and services, and success depends on people who have the skills to make that happen. The Academy is built to provide training in those skills. Its first program is the Frontier Deployed Engineer (FDE) Residency, aimed at hands-on software engineers.